**Do I need a particular Claude model to get OpenTelemetry traces?**

*We're about to wire up tracing, and I'd hate to find out halfway through that only the flagship models emit spans. Do I have to switch models first?*

No switch is needed. OpenTelemetry tracing on Claude Platform is available on every Claude model, so the model you pick has no bearing on whether a request can be traced. OpenTelemetry (OTel) is a vendor-neutral standard that most observability platforms support, and a span is one step in a trace, such as a model request or a tool use. The supported list runs from models like `claude-haiku-4-5-20251001` to `claude-opus-5-6`. What varies is the platform: Messages API tracing is offered on all seven supported platforms, while Managed Agents tracing is listed on three.